To look at skill usage on one surface, such as Claude Code or Cowork, a Claude Enterprise organization chooses among five values: `chat`, `claude_code`, `cowork`, `office_agent` and `chat_cowork_unified`. The last of these has a condition, because it works only where Chat and Cowork unified is available. The chosen value follows `product:` in a `filter[]` entry, as in `filter[]=product:cowork`, sent with a `read:analytics` API key to the Claude API's beta endpoint `GET /v1/organizations/analytics/skills`.